# Questions and answers: version requirements for Claude Code environment variables

**I run Claude Code v2.1.300. Which variable turns off feature-flag fetching?**
Use `DISABLE_GROWTHBOOK`. It is the only name that v2.1.124 through v2.1.318 read. The newer name, `CLAUDE_CODE_DISABLE_FEATURE_FLAGS`, requires v2.1.319 or later, and the older name still works after you upgrade. Turning off flag fetching makes Remote Control unavailable.

**On that same version, can I remove the time limit on critical-path removals?**
Yes, because `CLAUDE_CODE_DISABLE_DANGEROUS_RM_TIMEOUT` needs v2.1.281 or later. A value of `1` turns off the time limit and denials that the `auto` and `bypassPermissions` modes apply to critical-path removals. The removals are still reviewed. In `auto` mode the classifier receives them, and in `bypassPermissions` mode you get an untimed prompt wherever Claude Code is able to show one. Set the variable in the environment that starts Claude Code, since a copy in a settings `env` block is ignored:

```bash
export CLAUDE_CODE_DISABLE_DANGEROUS_RM_TIMEOUT=1
claude
```

**What version do I need to move read-only Bash commands to Git Bash on Windows?**
You need v2.1.333 or later. Setting `CLAUDE_CODE_DISABLE_IN_PROCESS_SHELL_READS` to `1` then runs those commands in Git Bash and not inside Claude Code.

**A question appeared over a mod's pane and ignored my keys. Can I change that?**
When a mod's pane fills the terminal, a prompt that asks a question over it disregards most keys until you pause typing. Screen reader mode is exempt from this wait. On v2.1.334 or later, setting `CLAUDE_CODE_DISABLE_EARLY_KEY_GUARD` to `1` turns the wait off. Project and local settings cannot supply this variable, so export it in your shell before running `claude`.